Is plain text acceptable when reporting a garbled call back to Claude? A moving company's developer asks because her inventory assistant streams furniture lists unbuffered, using `eager_input_streaming`, and some lists arrive as broken JSON.

Plain text is allowed: on the Claude API, the `content` of a `tool_result` block does not have to be JSON. Wrapping the bad input under a single key still has two benefits. Claude is told unambiguously that the application received invalid JSON, and the original input is preserved for debugging.

```json
{
  "INVALID_JSON": "<the unparseable input you received>"
}
```

She builds this object with her JSON library so that special characters are escaped, serializes it to a string, uses that string as `content`, and sets `is_error` to `true`. This handling does not apply to a strict tool call whose block stays open, which is dropped from the next request.